# Worked example: reviewing a contract that is waiting for signature

Suppose a shop owner who has installed Anthropic's Small Business plugin asks Claude to review a supplier agreement that is pending in DocuSign. The plugin's contract-review skill has instructions for fetching such a contract through the DocuSign MCP connector. The two paths below show what those instructions call for.

**Path A: the envelope is available.** DocuSign keeps the agreement in an envelope, so the first call is `getEnvelopes`, which lists envelopes. According to the skill's DocuSign reference, the envelopes in the list come with `envelopeId`, `emailSubject`, `createdDateTime`, `status` and `recipients`. If several envelopes are pending, fields such as `emailSubject` and `recipients` could help tell the supplier agreement from the rest.

None of those five fields is the contract text. To read the agreement, the skill has Claude call `getEnvelope` with the matching `envelopeId`, which yields the full envelope details. After that, Claude is to download the document for reading.

**Path B: the contract cannot be fetched.** Perhaps the owner never connected DocuSign, or the envelope for the supplier agreement is not found. For either situation the skill gives Claude one message to use:

```
"DocuSign isn't connected — paste the contract text or attach the file directly."
```

The owner can then paste the agreement's text into the conversation or attach it as a file.